**Detecting rate limits in a TypeScript Agent SDK session**

An app built on the Claude Agent SDK for TypeScript hears about rate limits through the message stream. When the session meets one, a message with `type: "rate_limit_event"` arrives. Read `rate_limit_info.status` to tell the three cases apart: `"allowed"`, `"allowed_warning"`, and `"rejected"`. Numeric fields such as `resetsAt` and `utilization` may be missing, so check for them before use. The type that describes this message is `SDKRateLimitEvent`.

```typescript
import { query } from "@anthropic-ai/claude-agent-sdk";

for await (const message of query({ prompt: "Hello" })) {
  if (message.type === "rate_limit_event") {
    const { status, resetsAt, utilization } = message.rate_limit_info;
    console.log(status, resetsAt, utilization);
  }
}
```